**VS Code extension version 2.1.299 and mod drawings**

Version 2.1.299 of the Claude Code VS Code extension is the first whose chat panel draws for mods, the plugins that add drawings and other behavior through hooks. With an older extension, a drawing that works in the terminal won't appear in the chat panel, although the mod's other hooks still run. VS Code's Extensions view shows the installed version and is also where the update is made. Sessions that don't fetch feature flags need extension 2.1.304 or later.